Regular expressions can pull the summary and the intent out of Claude's ticket classification response as separate values, because each part is wrapped in its own XML tags. Code can then act on either one alone. In this Python snippet, `summary_and_intent` holds the response text, and the intent is extracted similarly from its `<intent>` tags:

```python
import re

summary_match = re.search(
    r"<summary>(.*?)</summary>", summary_and_intent, re.DOTALL
)
summary = summary_match.group(1).strip() if summary_match else ""
```